During a debugging session, Omar needs print statements everywhere, and a warning he set up earlier keeps firing. He wants to silence it for now and keep it for later.

In the hookify plugin from Anthropic's claude-plugins-official repository, each rule is a `.local.md` file, and the footer of the `/hookify:list` output explains how to manage one. Omar disables the rule by setting this in the file's frontmatter, the YAML block at the top:

```
enabled: false
```

Setting `enabled: true` turns it back on. To modify a rule, he edits the `.local.md` file directly, and to delete it, he removes that file. A new rule is created with the `/hookify` command. Disabling fits Omar's case because the file stays in place.